Verification tools let Claude check the correctness of its own work without continuous human feedback, a need that grows as autonomous tasks get longer. For user interface work, three options on or alongside Claude Platform are helpful: the computer use tool, the browser use tool, and a browser automation MCP server. Providing such tools is a recommended step when setting up a task that spans multiple context windows.